Small nonprofits use a grant-writing tool that calls Claude through Amazon Bedrock, and most of them have no storage bucket of their own. The vendor wants to give these customers a Claude Fable model for long proposals and needs to know what to switch on first.

Such customers don't use Enterprise Frontier Safeguards (EFS), the option that keeps retained prompts and responses in customer-controlled storage. To serve Claude Fable models or Claude Opus 5.6 to end customers without EFS, an EFS platform sets its AWS account's retention mode to `aws_review`:

```bash
aws bedrock put-account-data-retention --mode aws_review --region us-east-1
```

That call covers `us-east-1`. Run it again, changing `--region`, for every other Region the tool uses. The nonprofits need no Bedrock project, only a user profile that identifies each of them to Anthropic, and Amazon stores and reviews any of their requests that are retained.